# Which status code should a Claude Managed Agents webhook handler send back?

The HTTP status that your endpoint returns tells Claude Managed Agents (beta) what to do with an event. Choose it deliberately.

**The event was handled, or you don't need it again: send any `2xx`.** That acknowledges the delivery. A Python handler for `session.status_idled`, the event for an agent that is waiting on input, fetches the session first and then acknowledges. Here `event` is the verified event, `client` is an `anthropic.Anthropic()` instance and `notify_user` is your own function.

```python
if event.data.type == "session.status_idled":
    session = client.beta.sessions.retrieve(event.data.id)
    notify_user(session)
return "", 204
```

**Handling failed and another try might work: send a failure status outside `3xx`.** The response counts against the endpoint and the event is retried. The allowance is small: at most three attempts for each endpoint and event, spaced by jittered exponential backoff between 5 and 120 seconds.

**The service now lives elsewhere: never send a `3xx`.** Anthropic doesn't follow redirects. The first such response sets the endpoint to `disabled`, without a retry, and records `auto-disabled: endpoint URL returned a redirect (3xx)`. Relocate by adding an endpoint with the new URL and the same event types, deleting the old one, and changing `ANTHROPIC_WEBHOOK_SIGNING_KEY` to the new endpoint's secret.

**Can repeated failures switch the endpoint off?** They can, but only when they are unbroken. Deliveries that fail continuously for a sustained period lead to `auto-disabled after sustained delivery failures`. What matters is how long the failing lasts, not how many deliveries fail. One `2xx` restarts the window, so a single event that fails now and then can't disable the endpoint.